**The ACME Tickets storefront**

The storefront of ACME Tickets, the entertainment demo in the GitHub repository anthropics/commerce-agents, is the buyer-facing surface. It does four things in the buying flow: it maps the room, itemizes the all-in price, holds tickets on a server timer and stages checkout. A waitlist, a wallet and ticket transfers are also available on the page.